**Keeping remote deletes refused on self-hosted runners**

Olumide operates self-hosted runners whose Claude Code sessions run in auto mode and can reach build servers over SSH. He counted on certain delete commands being refused and wants that to continue.

Claude Code 2.1.359 (January 5, 2027) changed auto mode to decide more deletes that it used to refuse, such as:

```
ssh host "cd dir; rm -rf $DIR/*"
```

To keep refusing these on self-hosted runners, Olumide adds a deny rule for any one Bash command, for example `Bash(shutdown:*)`. The rule doesn't have to name the delete command.

Placement matters, because the rule belongs in the managed settings in effect on the runner. If his sessions receive server-managed settings, it goes there. Otherwise it goes in the runner's `managed-settings.json`.